**Q: First time issuing a hold with the litigation-legal plugin. What should I have ready, and how fast does it go out?**

The legal-hold skill in anthropics/claude-for-legal collects six inputs. Scope is the categories of documents, data and communications. Custodians are named individuals likely to hold responsive material. The date range usually starts at the triggering event or earlier and runs through the present and ongoing. Systems include email, Slack/Teams, file shares, devices (including BYOD if applicable), Jira/Asana, CRM and legacy systems. The last two are urgency and the hold's effective date. On timing, the skill says that if litigation has already been served, or a demand has been received with a threat of suit, the notice goes out the same day.